**A reviewer flagged my Claude Managed Agents container code: it calls `handle_item()` with no IDs and never checks whether the work item is a session. The container is launched by `ant beta:worker poll --on-work`. Are those bugs?**

Neither is. In a container started that way for a self-hosted sandbox, `EnvironmentWorker.handle_item()` needs no arguments. It falls back to `ANTHROPIC_WORK_ID`, `ANTHROPIC_ENVIRONMENT_ID` and `ANTHROPIC_SESSION_ID` for IDs, to the worker's `environment_key` and then `ANTHROPIC_ENVIRONMENT_KEY` for the key, and to `ANTHROPIC_WORK_SECRET` for the per-session secret.

A type check would be redundant as well. When the claimed item isn't a session work item, `handle_item()` ignores it and force-stops it without any code from you.